**What Claude saves to memory in Cowork, and how to make it forget**

*Company-deployed Claude Desktop, own model provider. What gets remembered, and can I undo it?*

In that kind of deployment, Claude saves what you tell it, not its own findings. It is told to save private details, such as your health, your pay or a card number, only when you ask. If it already holds a private detail and you say it has changed, Claude updates it.

Ask Claude to forget something, and it can permanently delete the memory that holds it. Location limits this: inside a Cowork project, Claude can delete only from that project's memory.